**Four ways to find a pattern in train failures**

A pattern in a Claude-powered app's eval results can surface by ranking cases on the target metric, by contrasting those that scored poorly with those that scored well, by checking how metrics move together, or by noticing cases whose score never budges between rounds. None of these is mandatory in a hill-climbing round. After scanning the train split's scores, the choice among them belongs to the analyzer subagent.